**Q: How can I get Claude to weigh alternative explanations during a long investigation and leave a trail I can inspect?**

Anthropic's sample prompt for complex research covers both:

```text
Search for this information in a structured way. As you gather data, develop several
competing hypotheses. Track your confidence levels in your progress notes to improve
calibration. Regularly self-critique your approach and plan. Update a hypothesis tree or
research notes file to persist information and provide transparency. Break down this
complex research task systematically.
```

The competing hypotheses supply the alternatives, and logging confidence levels is meant to improve calibration. Your trail is the hypothesis tree or research notes file, which persists information and makes the work transparent. Taken together with the regular self-critique and the systematic breakdown, the approach helps Claude work through large corpora methodically and critique its findings iteratively.